**Q: I believe the GitHub connection in Claude Enterprise started out as a beta for only some users. Is that so, and what was it for?**

That's correct. Anthropic introduced the native GitHub integration with the Claude Enterprise plan on September 10, 2024, and on that day it was available in beta for early Enterprise plan users. Anthropic said it planned to make the feature more broadly available later that year. The integration lets engineering teams sync GitHub repositories with Claude and work alongside their codebase. The uses Anthropic named were iterating on new features, debugging issues and onboarding new engineers.